The brand manager at an advisory firm keeps getting decks back with the wrong bullet marks and mismatched fonts. He asks what an agent is told to notice about the house look before it adds anything.

For Anthropic's Pitch Agent plugin, the answer is in the pitch-deck skill's Content Mapping Reference, part of the anthropics/financial-services repository. Because each template has its own style, the second step of template analysis tells Claude to observe five conventions. The first is the color scheme used for headers, backgrounds and accents. The second is the fonts and sizes already set. The third is box styling, meaning whether content boxes have sidebars, borders or shading. The fourth is the bullet symbols the template uses, and the fifth is how parallel sections are aligned. This happens before the template is populated.